`resets_at` gives the reset time of a limit, as an ISO 8601 time, in each `limits` entry that an LLM gateway returns to Claude Desktop's `GET /api/oauth/usage` request. The value affects the notice that appears above the message box when a user comes close to a limit. Without a `resets_at` in the future, the user sees the limit on the **Settings > Usage** page but gets no notice.

```json
{"kind": "weekly_all", "percent": 18, "resets_at": "2027-01-11T00:00:00Z"}
```